**Decision guide: choosing a Propper skill by the document in hand**

Propper, a plugin in the Claude marketplace, handles agreements for e-signature: it generates documents from templates, places signature fields, routes documents for signing and monitors status. Three of its skills fit three different starting points, so the choice depends on what document already exists.

**When there is no document yet and a standard agreement is wanted,** the match is `agreement-starter-pack`. This skill installs a library of ready-to-use templates. According to the Propper listing, the library holds mutual and one-way NDA (non-disclosure agreement) templates, contractor and consulting agreements, an SOW (statement of work), an MSA (master services agreement), an offer letter, a waiver and a settlement release.

**When a document exists and gets rewritten for every customer,** the match is `build-gen-template`. It turns that document into a reusable template. The skill finds the values that change between copies, replaces them with merge fields (placeholders that are filled in for each copy) and declares the data behind those fields.

**When the agreement is already written and the question is about timing,** the match is `extract-contract-dates`. It pulls every date, deadline and notice window out of the agreement and produces a dated list. The list includes the effective date, the term and expiry, and any auto-renewal along with the notice deadline that comes before it.

The first two skills both end in templates, one from a ready-made library and one from a team's own document. The third reads an agreement and reports the dates in it.